`HTTPS_PROXY` is the environment variable that gives a forward proxy's address to the setup component and the tunnel client of a Claude Enterprise MCP tunnel. It applies only to networks that have a forward proxy. The value starts with `http://`, as in `http://proxy.example.corp:3128`. Leave `HTTP_PROXY` unset. `NO_PROXY` is unnecessary, since connections to Anthropic are the only ones that use the forward proxy.